**Staging began returning 404s from the Claude Messages API after I edited our config. We use message threads. Are they expiring?**

Possibly, but the status code alone can't tell you. When the API can't continue a message thread (beta), the continue request returns HTTP 404 with `error.details.error_code` set to `"thread_not_found"`. An unknown model also produces a 404, and that is not a thread error, so look for a mistyped model name in your edit. Test the code before you replay anything, as in this Python check on the parsed response body:

```python
details = body.get("error", {}).get("details") or {}
lost_thread = details.get("error_code") == "thread_not_found"
```

Even when it is `thread_not_found`, the error doesn't say why, so expiry is only one possible cause.